`getMeetingDetails` is the backend function in the Zoom plugin's Pattern 3 example (REST API + Meeting SDK events, in anthropics/knowledge-work-plugins) that fetches a meeting. It sends a `GET` request to the Zoom API's `/v2/meetings/` path with an access token in an `Authorization: Bearer` header. From the response it keeps four fields: `id`, `password`, `topic` and `join_url`.

```javascript
async function getMeetingDetails(meetingId) {
  const token = await getAccessToken();
  
  const response = await axios.get(
    `https://api.zoom.us/v2/meetings/${meetingId}`,
    { headers: { 'Authorization': `Bearer ${token}` } }
  );
  
  return {
    id: response.data.id,
    password: response.data.password,
    topic: response.data.topic,
    join_url: response.data.join_url
  };
}
```